**Q: Minimal Python for defining a Claude managed agent? And do I recreate it for every job?**

Create it once. In managed agents on Claude Platform, the agent is the reusable persona (model, system prompt and toolset), and you run it across many sessions, where each session is a single run. With the Anthropic Python SDK, call `client.beta.agents.create`. This example defines an agent on `claude-opus-5` with the agent toolset, Anthropic's bundled file, bash and web tools:

```python
import anthropic

client = anthropic.Anthropic()

agent = client.beta.agents.create(
    name="Line Counter",
    model="claude-opus-5",
    system="You are a helpful agent that completes small file tasks.",
    tools=[
        {"type": "agent_toolset_20260401", "default_config": {"enabled": True}}
    ],
)
```

Each new session then refers to this agent through `agent.id`.